The build-dashboard skill, in Anthropic's Data Analyst plugin, arranges both its KPI cards (headline number boxes) and its charts with CSS Grid. `.kpi-row` uses auto-fitting columns with a 200px minimum, and `.chart-row` uses auto-fitting columns with a 400px minimum. A `canvas` element inside a `.chart-container` is capped at 300px in height.

```css
.kpi-row {
    display: grid;
    grid-template-columns: repeat(auto-fit, minmax(200px, 1fr));
}

.chart-row {
    display: grid;
    grid-template-columns: repeat(auto-fit, minmax(400px, 1fr));
}

.chart-container canvas {
    max-height: 300px;
}
```